**Describing a tool argument in a Spring AI Java MCP server**

A tool argument sometimes needs its own explanation, such as the fact that a US state should be given as a two-letter code like CA or NY. In a Java Model Context Protocol (MCP) server built with Spring AI, the method-level `@Tool` description covers the tool as a whole, while text about one argument is attached directly to that argument:

```java
@Tool(description = "Get weather alerts for a US state")
public String getAlerts(@ToolParam(description = "Two-letter US state code (e.g. CA, NY)") String state) {
    // alert lookup
}
```

The annotation used for that per-argument text is `@ToolParam`.